The usage limits on a Claude plan cover your work with Claude, and that includes work done on shared boards. Planning a launch or mapping a process in Claude Whiteboards, the beta feature available on Pro, Max, Ultra, Team, and Enterprise plans, is counted against those plan limits just like your other activity with Claude.